**Listing the places Claude Code may fetch plugin marketplaces from**

To limit where Claude Code gets plugin catalogs (marketplaces), an administrator describes each permitted location as an object. A GitHub repository is `{ "source": "github", "repo": "your-org/approved-plugins" }`, and another git host is `{ "source": "git", "url": "https://gitlab.example.com/tools/plugins.git" }`; either can add `ref` and `path`. A hosted file is `{ "source": "url", "url": "https://plugins.example.com/marketplace.json" }`. Local copies use an absolute path: `{ "source": "file", "path": "/opt/marketplace/marketplace.json" }` or `{ "source": "directory", "path": "/opt/marketplace/plugins" }`. These objects go in the managed setting `strictKnownMarketplaces`. Comparison is exact, except for regex-based `hostPattern` and `pathPattern` entries and owner-level `github` wildcards.